**Briefing: what a deployment's sessions get, as Terraform reports it**

A Claude Managed Agents deployment creates sessions, and several read-only attributes in the Anthropic Terraform provider's `anthropic_beta_deployments` data source describe how those sessions are set up.

- **Agent and environment.** `agent` identifies the agent being run through an `id` string and a `version` number, because the reference is resolved to a concrete version. Sessions run in the environment whose ID appears in `environment_id`.
- **Opening events.** Immediately after a session is created, it is sent the events listed in `initial_events`.
- **Attached resources.** `resources` shows what is attached to the deployment's sessions. It echoes the input, with write-only credentials left out.
- **Stored credentials.** The vaults that supply stored credentials to those sessions are identified in `vault_ids`.
- **Tool behavior.** `async_tools` reports whether the agent can keep working and respond to messages while its tool calls run. The setting covers each session created from the deployment and takes one of two forms, `enabled` or `disabled`.
- **Spending.** When a budget is set, `budget` gives the spend ceiling stamped onto every session, and otherwise it is absent. Its `limit.max_list_cost` is the most list cost that a session may accrue. Negotiated discounts are ignored in that calculation, so the cap fires at or before the actual charge. The accompanying `currency` is an uppercase ISO-4217 code from a closed set that currently contains only `USD` and grows only when a new currency is priced.

The deployment also has `metadata`, a map of arbitrary key-value pairs limited to 16 pairs.